Values that only identify something, rather than serving as credentials, may sit directly in a GitHub workflow file or in repository variables. The federation rule ID, organization ID, service account ID and workspace ID fall into this category. They are what a workflow passes to Claude Code Action (`anthropics/claude-code-action@v1`) when it authenticates through Workload Identity Federation, the method that exchanges a GitHub OIDC token for a short-lived Anthropic access token.